# Design note: the assertion callback for self-hosted Claude Managed Agents

**Context.** Our self-hosted Claude Managed Agents server runs with `inference.provider: gateway` and `inference.credentials.supplier: oauth_exchange`, so it presents short-lived tokens to our model gateway. It starts by calling an HTTP service that returns a signed assertion. This note records how that callback and the server fit together.

**Authenticating the server.** `inference.credentials.assertion.auth.type` has no default and must be set. Two options exist. `mtls` uses a client certificate and needs both `auth.cert_file` and `auth.key_file`, the paths of the certificate and its private key. `bearer_file` needs `auth.token_file`, the path of a file containing a bearer token. We chose `mtls` because our hosts already have client certificates.

**Trusting the callback.** An internal authority issued the callback's certificate, so `inference.credentials.assertion.auth.ca_file` points to a PEM file of the authorities that the server should trust for it. The OAuth token endpoint has its own setting, `inference.credentials.exchange.ca_file`, which we would fill in the same way if we added an exchange.

**Session context.** `inference.credentials.assertion.forward_metadata` names the session metadata keys whose values the server passes along. The callback finds them under `session.metadata` in the request body. An API caller can write anything into those values, so the callback checks each one against our own records before relying on it.

**Lifetime.** `inference.credentials.renew_before` stays at its `90s` default. A cached token goes out of use 90 seconds before it expires, and the next model call uses a new one. Since the server rejects tokens valid for less than this value, the tokens we issue must last longer than 90 seconds. Shorter tokens would require a smaller `renew_before`.